**Q: To forecast spend on Claude Sonnet 5.6, can I multiply last month's token counts by the new rate? We're on Claude Sonnet 4 and Claude Haiku 4.5.**

Adjust the counts first. Identical text yields about 30 percent more tokens on Claude Sonnet 5.6 than on Claude Sonnet 4.6, Claude Sonnet 4.5, Claude Sonnet 4 or Claude Haiku 4.5. Text that measured 1,000 tokens on those models comes to roughly 1,300.

The rate moves in opposite directions for your two workloads. Against Claude Sonnet 4 (and Claude Sonnet 4.5 and 4.6), the price per token is lower, so a cheaper rate applies to more tokens. Against Claude Haiku 4.5, the price per token is higher, so both the rate and the count rise.